The Allowlist toggle turns on the desktop extension allowlist, which controls the desktop extensions that an organization's members can use in Claude Desktop. Owners and Primary Owners of Team and Enterprise plans reach it in five steps:

1. Open Claude Desktop.
2. Click your initials or name in the lower left corner.
3. Navigate to Organization settings > Connectors.
4. Switch to the "Desktop" tab.
5. Toggle Allowlist on.

The toggle is off by default.